**Worked example: choosing between Claude Sonnet 5.5 and Claude Sonnet 5.6 for a calculator feature**

A team runs a unit-conversion helper on Amazon Bedrock with Claude Sonnet 5.5. After each question it appends rounding rules as a mid-conversation system message, an entry with `role` `"system"` in the Messages API `messages` array. The team considers moving to Claude Sonnet 5.6 and checks three things.

**Platform coverage.** The feature exists on select models only. On Amazon Bedrock, the Messages API offers it for Claude Sonnet 5.5, Claude Haiku 5.5, Claude Opus 4.8, 5, and 5.5, Claude Fable 5 and 5.1, and Claude Mythos 5 and 5.1. Claude Sonnet 5.6 is absent, as are Opus 5.6, Fable 5.2, and Mythos 5.2, all of which the Claude API supports. To use the feature with Sonnet 5.6, the team could move to the Claude API or to the separate Amazon Bedrock (`bedrock-runtime`) platform, where it works through InvokeModel but not Converse.

**Prompt layout.** The helper's questions request a bare numeric result. On Claude Sonnet 5.6, following that kind of question directly with a system message of instructions or reference text can yield an incorrect answer. The current layout does exactly this:

```json
{"role": "user", "content": "Convert 38 miles to km. Result only."},
{"role": "system", "content": "Round to one decimal place."}
```

The revised layout places the rule first, in the same user message:

```json
{"role": "user", "content": "Round to one decimal place. Convert 38 miles to km. Result only."}
```

**Data handling.** Mid-conversation system messages are eligible for zero data retention (restrictions apply to Covered Models) and HIPAA readiness. They use the standard inference path, and nothing is stored server-side after the response.